"Where is this account actually in use?" Ingrid, a site reliability engineer, inherited an automation account in her employer's Anthropic organization, and the handover note doesn't say which team areas it was added to. She has its ID and a Go toolchain.

The Anthropic Go SDK answers with the beta method `client.Beta.Organization.ServiceAccounts.Workspaces.List`, which lists a service account's workspace memberships. It calls GET /v1/organizations/service_accounts/{service_account_id}/workspaces, and its positional string argument is the service account ID.

```go
var params anthropic.BetaOrganizationServiceAccountWorkspaceListParams
page, err := client.Beta.Organization.ServiceAccounts.Workspaces.List(ctx, serviceAccountID, params)
```

`client` is the SDK client and `ctx` is a `context.Context`. The returned `page` has the type `*pagination.PageCursor[anthropic.BetaServiceAccountWorkspaceMember]`, so its entries are membership records and not the workspaces themselves. Ingrid reads those records to write the list that the handover note left out.